The query that Claude sends to web search does not arrive in one piece when a Messages API response is streamed. In a Claude Opus 5.6 example, `{"query": "weather NYC today"}` came as seven fragments, beginning with an empty string, all ahead of the `content_block_stop` event for the `server_tool_use` block that represents the call. Concatenate them to rebuild the query. Every fragment sits in the `partial_json` field of an `input_json_delta`, inside a `content_block_delta` event.

```text
""  "{\"query"  "\":"  " \"weather"  " NY"  "C to"  "day\"}"
```